`console.url` needs a value for risk detection emails from a self-hosted Claude Managed Agents server to link to the console. If the emails arrive without that link, set `console.url` and apply the change. The value must be an `https` address made of only the scheme, host, and port. Otherwise, the server log shows `console.url is not an https URL` or `console.url carries a path`.